**Q: We're tight on space with a sales briefing from the S&P Global plugin's tear-sheet skill. Which part gets dropped first, and what would we lose?**

Conversation Starters goes first. It is section 7 of the Sales/BD template, whose sections are listed in priority order and cut from the bottom when space is constrained. You would lose 2-3 suggested talking points for the meeting, each framed as a question and synthesized from the data earlier in the tear sheet. Every starter must reference a specific strategic priority from Section 3, Strategic Priorities & Management Commentary, which describes what the prospect's leadership is focused on. The template gives a blunt reason for that rule: generic questions are useless.